**Keeping a Claude Code plugin's caches and dependencies through updates**

Caches, generated code, and installed dependencies like `node_modules` need a location that outlasts a plugin update. Claude Code gives each plugin a directory at `~/.claude/plugins/data/<id>/` and creates it the first time it is referenced. To form `<id>`, any character of the plugin identifier that isn't a letter, digit, `_`, or `-` becomes `-`. Plugins refer to this directory as `${CLAUDE_PLUGIN_DATA}`. It survives updates, but removing the last remaining installation deletes it by default, with exceptions that include the `--keep-data` uninstall flag.